**Local agents and Cursor's cloud agents compared**

The description of Cursor's Code with Claude San Francisco session, "Giving coding agents their own computers: how Cursor built cloud agents," contrasts two places where a coding agent can run. A local agent works on the developer's machine. A Cursor cloud agent works in an isolated virtual machine (VM) that belongs to that agent alone. The comparison below reflects the claims made in that description.

| Question | Local agents | Cursor's cloud agents |
|---|---|---|
| Where does the agent run? | On the developer's machine, competing for its resources | In its own isolated VM |
| Can it check its output? | It can't verify its own work | It can spin up browsers and test its own changes |
| How much runs at once? | Work bottlenecks at one or two tasks at a time | Agents deliver merge-ready PRs in parallel |

The three entries in the middle column are what the description means when it says that local agents "hit a ceiling": contention for resources, no self-verification, and a small number of simultaneous tasks. The right-hand column lists abilities that Cursor set out to give its agents by assigning each one a VM, alongside the basic job of writing code.

One number accompanies the contrast. A PR, or pull request, is a proposed code change, and the description states that the VM-based agents were, when it was written, behind 30%+ of the PRs merged internally at Cursor. That share concerns Cursor's own internal merged PRs.